**Q: So etoro shipped something like 6,000 features with Claude?**

No, that mixes up two figures. Anthropic's etoro case study, which covers the trading and investing platform's 2026 work with Claude, reported that etoro had delivered more than 450 features and 6,000 major code changes since February. The 6,000 counts major code changes, and the feature count is the smaller number, more than 450. The case study gives these totals among the outcomes of a year in which etoro rebuilt its mobile app and launched etoro Edge, its desktop platform for active traders, largely with Claude.